**Q: I'm building a credentials inventory. What should I list for our Claude Enterprise MCP tunnel?**

An MCP tunnel, which links private Model Context Protocol (MCP) servers to claude.ai, has four credentials:

- **Connect token:** `tunnel-client`, the tunnel client, uses it to open outbound connections to Anthropic.
- **Setup token:** `setup`, the setup component, uses it to add the certificate authority to the tunnel.
- **Certificate authority (CA):** it signs the proxy's certificate, and Anthropic uses it to verify that certificate.
- **Server certificate:** it belongs to `mcp-proxy`, the proxy that decrypts Claude's requests.

Record expiry dates as well. Tracking them for both tokens and certificates is a recommended practice. Scheduled runs of `setup` renew the server certificate.